**How automated debugging documents its fixes**

The automated debugging workflow with Claude attaches a detailed explanation to each fix, covering what went wrong and how it was resolved. In the Claude with Amazon Bedrock course, the example pull request is organized under three headings: "Error", "Root Cause" and "Fix Implemented". Together they give the corrected model ID, which was changed in the chatbot project's `lib/ai/providers.ts` file.